**Attach Bundle (Claude Tag, beta Organization API)**

Attach Bundle is the endpoint in Anthropic's beta Organization API that attaches a Claude Tag Bundle to a Slack channel or to a Slack workspace. A Bundle holds instructions, Plugins, GitHub repository access, credentials and domains. When the attachment is made to a workspace, the Bundle can be used in that workspace and in every channel in it. The request is a `POST` to the Bundle's `targets` path:

```
POST /v1/organizations/claude_tag/bundles/{bundle_id}/targets
```